Diffit's listing in the Claude marketplace lays out its workflow in two stages. In the first, the user asks Claude for what they need, and Diffit generates the resource while the user watches. In the second, the user can open the result in Diffit itself. There, according to the listing, they can edit the resource, add activities to it, and either print it or export it to their favorite tool.